The description field of the internal-comms skill, in Anthropic's anthropics/skills repository, states when Claude should use the skill: "whenever asked to write some sort of internal communications." A skill is a folder of instructions and resources that Claude loads for a specialized task, and the description sits at the top of its `SKILL.md` file. The kinds of writing that internal-comms covers include 3P updates (Progress, Plans, Problems), company newsletters, FAQ responses, status reports, leadership updates, project updates and incident reports. The description's list of examples ends with "etc."